Which comes first when a Java client rejoins a Claude Managed Agents session: fetching the history or connecting to the live feed? The connection comes first, even though the history is processed first. An open stream holds incoming events in its buffer while the client lists the past ones, so events emitted during the listing are waiting when the live loop starts. In the Anthropic Java SDK (beta namespace), the method that opens this stream is `streamStreaming`, and the history listing goes inside its try-with-resources block.

```java
try (var stream = client.beta().sessions().events().streamStreaming(session.id())) {
    for (var past : client.beta().sessions().events().list(session.id()).autoPager()) {
        // history is read here while `stream` buffers live events
    }
    // tail `stream` next
}
```